**Tool input failed validation. What do I send back to Claude?**

*Manual loop, `eager_input_streaming` on. I have the `tool_use` block, but its input is junk.*

Don't run the tool. Eager streaming means the Claude API didn't validate that input, and since you still hold the block (after `finalMessage()` in TypeScript, `get_final_message()` in Python, or from raw SSE), you can answer it. Return the raw text as an error result so Claude can retry:

```json
{
  "type": "tool_result",
  "tool_use_id": "toolu_01...",
  "is_error": true,
  "content": "{\"INVALID_JSON\": \"<the unparseable input you received>\"}"
}
```

Use the ID from the block you are answering. Produce the `INVALID_JSON` wrapper with your language's JSON library instead of concatenating strings, so that any quotes in the bad input get escaped.